**How government entities purchase Claude**

A government entity buying Claude has a choice of seller. It can purchase directly from Anthropic, or it can go through a company that handles resale and distribution for Anthropic. The second path is closed to commercial entities, which Anthropic says cannot procure that way. The reseller and distributor in question is Carahsoft.